For a meetup talk, a hobbyist is preparing slides about her astronomy agent, which answers questions while it stacks telescope images for several minutes. One slide summarizes the feature behind it, and her draft reads "zero data retention: never." A friend suspects the wording is too absolute.

The friend is right. Her agent uses async tools in Claude Managed Agents, a beta feature (header `managed-agents-2026-04-01`) that lets an agent keep working and respond to messages while tool calls run. Its status for zero data retention, abbreviated ZDR, is "Not eligible," with exactly one exception: self-hosted Managed Agents under Legacy ZDR. Outside that case, ZDR does not cover the feature. Sessions are stateful resources, and their transcripts persist until the developer deletes them.

An accurate slide would read: "Not eligible for ZDR, except self-hosted Managed Agents under Legacy ZDR."